Five seconds after its Zoom WebSocket closes, the Zoom plugin's sample code tries to reconnect. The delay is set in the `close` handler:

```javascript
ws.on('close', () => {
  console.log('❌ WebSocket connection closed. Reconnecting...');
  setTimeout(connectWebSocket, 5000);
});
```

The rescheduled function begins with `const accessToken = await getAccessToken();`, so every reconnection requests an access token anew. Alongside `close`, handlers exist for `open`, for `error`, and for `message`, which runs the data through `JSON.parse`. All four are set up in `connectWebSocket`, part of the plugin's guide on retrieving meeting details and subscribing to events.